Does Apple see a prompt when an app calls Claude through Apple's Foundation Models framework? It does not, and it does not see the response either. Traffic runs directly between the app and the Claude API with no Apple hop in between. This is how requests travel in Claude for Foundation Models, the Swift package (in beta) that provides Claude as a server-side model for the framework.